Each time a data analyst clicks "refresh schema" in her team's notebook app, the app runs a command itself and forwards the output to the agent. The agent answers every one of those updates, which spends a model call that nobody asked for. In the TypeScript Agent SDK, the app's developer can set `shouldQuery` to `false` on the `SDKUserMessage` that carries the output.

```typescript
const context: SDKUserMessage = {
  type: "user",
  message: { role: "user", content: schemaOutput },
  parent_tool_use_id: null,
  shouldQuery: false,
};
```

Claude Code appends this message to the transcript without starting an assistant turn. The message is held and then merged into the next user message that does trigger a turn, so the schema arrives together with the analyst's next real question. The field is meant for injecting context, such as the output of a command run out of band.